**Weak and sound reporting compared, under the root-cause-capa skill**

The root-cause-capa skill in Anthropic's Claude for Manufacturing plugin warns against several ways of misreporting a quality investigation. Each pair below contrasts the error with what the skill requires.

**Drift asserted, or drift shown.** Writing "drift was checked" with no limit displayed does not show the work. For the statistical process control check, the figures block needs five rows: centreline, UCL (upper control limit), LCL (lower control limit), the basis (individuals or X-bar, n points, which runs), and the run rule with its result. They appear even if nothing drifted, since the numbers prove that the check ran.

**One set of limits, or two.** Treating control limits as specification limits is, by the skill's account, the most common error in this area. A process may be in control and still produce scrap, or sit inside spec while out of control. The skill tells Claude to report against both and label which is which.

**A bare count, or a count with its base rate.** Night shift holding eleven of fourteen failures means nothing if it also ran eighty percent of the parts. The skill names this as the most common way a clustering claim comes to nothing, so the base rate goes beside every cluster. Small numbers are reported as small, and a two-to-one split of three failures across shifts is no pattern.

**First occurrence, or no history to search.** The nonconformance report (NCR) carries a recurrence finding from the history search run at its creation, which the skill reads forward and weights heavily without re-deriving it. The value `no_searchable_history` is not a first occurrence and must never be written up as one.